**Questions and answers: filling in a feature inventory row for Claude's memory tool**

An engineer cataloging the Claude Platform features in an application can complete the memory tool's row with the answers below. The memory tool is the feature that lets Claude save information to files under `/memories` and retrieve it in later conversations.

**Which requests does the data handling status cover?**
It covers requests to `/v1/messages` that use the `memory` tool. Both the zero data retention (ZDR) status and the HIPAA status are stated for that endpoint, which belongs to the Messages API.

**What goes in the HIPAA column?**
Eligible. The memory tool qualifies for HIPAA readiness, and the entry carries no additional details or listed restrictions.

**What goes in the ZDR column?**
Eligible, followed by the note that restrictions apply to Covered Models. That note is attached to ZDR only and does not appear in the HIPAA entry.

**Where do the memory files live, and who decides how long they last?**
They live in storage that the application's developer runs. Claude sends requests for file operations, the application executes them, and so retention of the files is under the developer's control.

**Which models should the row list?**
All of them. The memory tool is available on every model through the Messages API, so the row needs no per-model exceptions for availability.

**Which platforms?**
Seven: Microsoft Foundry, the Claude API, Claude Platform on AWS, Amazon Bedrock, Amazon Bedrock (bedrock-runtime), and Claude Models on Google Cloud in both its Google managed and Anthropic managed forms.